The self-service pathway for deleting a Claude Console organization, which a Console Admin follows in Console settings, is not available for every organization. In some scenarios the organization cannot be deleted this way. When that applies, a message about contacting the Support team appears as the Admin tries to delete it, and Anthropic's Support team must be contacted to carry out the deletion.